The people-report skill in Anthropic's human-resources plugin (knowledge-work-plugins repository) supplies a Markdown template, headed with the report type and date, that has five parts:

```markdown
## People Report: [Type] — [Date]

### Executive Summary
[2-3 key takeaways]

### Key Metrics
| Metric | Value | Trend |
|---|---|---|
| [Metric] | [Value] | [up/down/flat] |

### Detailed Analysis
[Charts, tables, and narrative for the specific report type]

### Recommendations
- [Data-driven recommendation]
- [Action item]

### Methodology
[How the numbers were calculated, any caveats]
```

The summary comes first, and the explanation of calculations and caveats closes the report.